Client-side callback functions are the part of a Model Context Protocol (MCP) application that handles logging and progress notifications. The work is split between the two sides of the connection. The MCP server emits the log messages and progress updates while a tool runs, and the client application sets up callbacks to receive them. How users see the notifications is decided by the client application, not by the server.